# Decision guide: preparing runners for the self-hosted Agent Proxy

These are the choices to make before self-hosted Claude Code runners send traffic through the self-hosted Agent Proxy, which is in public beta.

**When do existing runners move?** Only at the moment you switch them to the runner egress rule, which restricts what a runner can reach. Use the time before that to build a runner image that trusts the proxy's certificate authorities and to prepare the settings that runners require behind the proxy. Also review the paths around the proxy that sessions keep, the git and GitHub limits, and, before any session sends traffic, what Anthropic receives and how to limit it.

**Do the runners need to register directly?** Answer this first. A wrapper script that runs `decode-token` is one case that needs it.

**Which kind of runner, and where?** Choose on-demand runners. Start each one on a different host from the orchestrator that launches them, which keeps the environment secret off the runners.

**Credential or Domain entry?** Hosts are allowed in a Claude Tag bundle that applies to the runners' sessions.

| Host | What to add |
| :- | :- |
| Needs a sign-in | A credential, with a secret reference if its value should stay on the proxy's side |
| Needs no sign-in | A **Domain** entry |
| Anthropic API's host, or an Anthropic host allowed by default | Nothing |

**How broad should an entry be?** As narrow as the work permits. A custom connector gets only the **Allowed websites** entries and path prefixes it needs, and the Anthropic API's host isn't among them. Credentials should be short-lived. Name specific hosts and avoid `*` or a broad wildcard, because the proxy also connects to private address ranges.